The head of a support team wants to ask her routing agent, at the end of a run, why any given ticket went to a particular team, and to get the original reasoning back word for word. Her engineer proposes having the agent condense its history as it goes to save tokens.

Those two goals conflict. SDK-based automatic context compaction (`compaction_control`, Anthropic Python SDK 0.74.1 or later) clears the conversation history and resumes from a summary. In ticket processing, the summary retains ticket IDs, categories, priorities, teams and outcomes, but loses detailed classification reasoning, full knowledge base article text and complete drafted responses.

The November 24, 2025 Claude Cookbook tutorial therefore lists tasks requiring full audit trails among those that should avoid compaction, since they need access to all previous details. The engineer should leave compaction off for this agent.